**`allowAllUnixSockets` in the TypeScript Agent SDK**

`allowAllUnixSockets` is a boolean field of `SandboxNetworkConfig`, the type of the `network` object inside the `sandbox` option of `query()` in the TypeScript Agent SDK. Setting it to `true` allows access to all Unix sockets. On Linux, it also allows access to VM sockets (`AF_VSOCK`). The default is `false`. Unix sockets can expose system services that reach outside the sandbox.

```typescript
options: {
  sandbox: { enabled: true, network: { allowAllUnixSockets: true } }
}
```